**Q: My internal load balancer already has an `elb.amazonaws.com` address. Can't I just hand that to developers as the Claude apps gateway URL?**

Use your own name instead. The ALB's `*.elb.amazonaws.com` name does resolve to private addresses on an internal Application Load Balancer, but it can't carry your ACM certificate. Developers need a privately resolvable hostname, so in a Route 53 private hosted zone, alias the gateway's internal DNS name to the ALB. Then set `listen.public_url` in `gateway.yaml` to that hostname:

```yaml
listen:
  public_url: https://claude-gateway.internal.example.com
```

On ECS Fargate, changing `public_url` means rebuilding and pushing the image under a new tag, registering a new task definition revision, and redeploying. These steps follow the worked AWS example, which is not a supported production deployment.